A museum's audio-guide app attaches a long exhibit catalog to every visitor question and marks it for reuse. The developer runs the same request through a size check ten times, waiting for some sign that the catalog has been stored, and sees none.

That result is expected. The Claude API's token counting endpoint, `messages/count_tokens`, accepts `cache_control` blocks, the markers used for prompt caching, so the app can submit its request with them left in place. The endpoint does not act on them, though. It returns an estimate of input tokens computed without caching logic. Prompt caching, which reduces cost and latency on repeated prompts by caching prompt prefixes, occurs only during actual message creation. To observe or trigger caching of the catalog, the developer has to create real messages.